**Q: Our parsing code is built around the beta Files and Skills response shapes, and we can't rewrite it this sprint. Are those shapes gone once we upgrade the Anthropic SDK?**

They are still reachable. In the August 27, 2026 releases (Python 1.2.0, TypeScript 0.122.0, Go 1.68.0, Java 2.59.0, Ruby 1.67.0, C# 12.44.0), `client.beta.files` and `client.beta.skills` stopped sending the `files-api-2025-04-14` and `skills-2025-10-02` beta headers. As a result, they began returning the same shapes as `client.files` and `client.skills`.

The headers determine the shape. Requests that still send those beta headers keep receiving the beta shapes, so you would have to include them yourself, since the `client.beta` methods no longer add them in these versions.